**Click members and their inputs**

`left_click`, `right_click`, `middle_click`, `double_click` and `triple_click` share one input shape in the Claude API computer use toolset `computer_toolset_20260801`. The optional `coordinate: [x, y]` sets the location; when it is omitted, the click happens at the current cursor position. The optional `text` lists modifier keys: `shift`, `ctrl`, `alt`, `super` (the Command or Windows key), or a `+`-joined combination.

```json
{ "coordinate": [500, 300], "text": "ctrl+shift" }
```

Unlike the `hold_key` member, which holds a key for a set duration, `text` keeps modifiers down only during that click or scroll.